**Q: What does tearing down a Zoom Meeting SDK integration on Linux properly involve, and is there anything to check before shipping an update?**

For teardown, the Zoom plugin's Meeting SDK Linux preflight runbook (the plugin is a Claude plugin in Anthropic's knowledge-work-plugins repository) gives two instructions: leave the meeting and release SDK resources cleanly, and remove listeners and subscriptions when the component or app is torn down. For updates, it says to re-check Zoom's quarterly version enforcement windows before you release. The runbook groups these three items under one check, "Confirm Cleanup + Upgrade Posture," which is the fifth in its sequence.